**Why would tool token counts still be published for Claude models labeled "retired"? Doesn't that mean nobody can call them?**

A Claude model marked as retired in the Claude API tool use pricing may still be available on other cloud platforms. The exceptions differ by model. Claude Opus 4 and Claude Sonnet 4 are retired except on Claude Models on Google Cloud (Google managed). Claude Opus 4.1 is retired except on that same Google Cloud offering and on Bedrock. Claude Sonnet 4.5 is retired except on Amazon Bedrock (bedrock-runtime). Each still has a listed size for the system prompt that enables tool use: with `tool_choice` of `auto` or `none`, 496 tokens for Claude Sonnet 4.5 and 313 for the other three.